# Troubleshooting: 400 errors when creating a Claude Managed Agents session on Amazon Bedrock

These entries cover `POST /anthropic/v1/sessions` in the beta API.

**The `model` override is rejected.** Amazon Bedrock expects an inference profile ID such as `us.anthropic.claude-sonnet-5-5`, sent as a string or as `id` in an object. It refuses `claude-sonnet-5-5` (a Claude model name), `anthropic.claude-sonnet-5-5` (no geography prefix) and inference profile ARNs. Choose the prefix with care, because `us.`, `eu.`, `global.` and the like decide where the model runs.

**The `tools` override mentions a web tool.** A `configs` entry for `web_fetch` or `web_search` fails because Amazon Bedrock supports neither tool. Remove the entry.

**A `budget` is set and a model has no list price.** `budget` is the session's enforced spend ceiling. It requires a list price for every model that the session can run, which means the agent's model and also the model of each agent in its `multiagent` roster. Check the roster as well as the main agent.

**The error names `budget` because the service does not support the field.** No session was created, and repeating the same request changes nothing. You can send it again without `budget`, but a session created that way is uncapped. Do so only if running with no spend ceiling is acceptable to you.

**The role is not on the agent's allowed list.** An agent can have a list of allowed IAM roles, and no response reveals it. The session's role has to appear in that list whether you named the role or the session took it from the agent. The remedy is a new agent, which starts without such a list.